**Gateway base URL**, **Bedrock base URL**, and **Vertex AI base URL** are fields on the **Connection** page of the Enterprise Admin Console, the Anthropic-hosted console that holds an organization's Claude Desktop 3P configuration. Each field takes an `https://` URL. Each also accepts `localhost`, `127.0.0.1`, or `[::1]` over `https://` or `http://`, provided that every device runs Claude Desktop 1.52386.0 or later. A localhost address is appropriate only when a proxy or tunnel to the inference provider runs on every device, since Claude Desktop sends model requests to whatever program answers at that address.